A fiction app streams long novellas to readers as Claude writes them. The developer worries that continuing after a cutoff will show the same paragraphs twice on screen.

The Anthropic SDK's auto-resume helper for Resumable Messages (beta) avoids that. Resumable Messages lets one turn span several requests, and the helper, such as `BetaAutoResumeMiddleware` in Python, is passed at client creation. It applies to requests sent through the beta messages interface:

- Python and TypeScript: `client.beta.messages`
- C# and Go: `client.Beta.Messages`
- Java and Rust: `client.beta().messages()`
- PHP: `$client->beta->messages`

For those calls, the SDK enables Resumable Messages, sends the `resumption-2026-10-08` beta header, and returns the output of all the requests as one response. Its stream doesn't repeat output from before a pause, so the app can display the text as it arrives.